Suppose an administrator accepts a risk on the claude.ai Security posture page, later leaves the company, and the organization itself is eventually deleted. The record of that attestation survives the departure, the removal of the account and the deletion of the organization, although keys belonging to the deleted organization no longer work. It persists because it is an activity in the Compliance API Activity Feed, which retains activities for 6 years.